**Q: Setting up a fresh container to run the interactive `ant` loop for Claude Managed Agents. What has to be installed, and which lines manage the stream?**

You need `ant` 2.14.1 or later and `jq`. Three pieces of shell handle the stream's lifetime:

```sh
exec {stream}< <(ant beta:sessions:events stream --session-id "$SID" --format jsonl)
sleep 1
# send the kickoff message here

while IFS= read -r -u "$stream" event; do
  case $(jq -r .type <<<"$event") in
    session.status_idle|session.status_terminated) break ;;
  esac
done
exec {stream}<&-
```

The first `exec` uses process substitution, `<(...)`, to run the stream command and hold its output on a file descriptor stored in `$stream`. The script can then send the kickoff while the stream stays open. `read -u "$stream"` takes one event at a time from that descriptor, and `exec {stream}<&-` closes it after the loop ends.